The `tool_choice` setting has a restriction on Claude Fable 5.1 and Claude Mythos 5.1. Two of its types, `any` and `tool`, return a 400 error on these models. Anthropic's changelog tells developers to use strict tool use or structured outputs instead. A request that sets `tool_choice` to either type has to be changed before it will work on Fable 5.1 or Mythos 5.1.